**Mock interview: a backend candidate on Claude API citations**

*A user uploads one report in the first message and another five turns later. A citation says `document_index` 1. Which report is it?*

"The second one. The index counts from 0 over all document content blocks in the request, and the list runs across every message, so it doesn't restart with each turn."

*That report is a PDF, and the citation's range starts at page 7 and ends at 8. What do you display?*

"Page 7 alone. Pages count from 1 and the end is exclusive. Character indices for plain text and block indices for custom content also have exclusive ends, but those count from 0. Block indices point into the custom document's `content` list."

*The product team wants the author's name to be citable. It currently sits in `context`.*

"Then it has to move into the document's `source` content. `title` and `context` are optional and reach the model, but cited content never comes from them. For metadata that needs no citation I'd leave it in `context`, as text or stringified JSON, since `title` is limited in length."

*Answers now show long quoted passages. Does that inflate output tokens?*

"Not through `cited_text`. The model emits citations in a standardized internal format, and the API parses that into the quoted text and location indices. `cited_text` is a convenience field that doesn't count toward output tokens. Passing it back in later turns doesn't count toward input tokens either."

*So enabling citations is free?*

"No. Input tokens go up slightly, because of system prompt additions and the chunking of documents. The feature is very efficient on the output side, and it works the same way on all active models, `claude-opus-5-6` included."